**Comparing three tool families in the Apify plugin for Claude: runs, datasets and key-value stores**

Apify's plugin in the Claude marketplace lists its tools by name. Three groups of four tools each share a naming pattern. They concern Actor runs (Actors are Apify's tools for web scraping, crawling, data extraction and web automation), datasets and key-value stores.

| Family | Base name | List tool | Other tools |
|---|---|---|---|
| Actor runs | `get-actor-run` | `get-actor-run-list` | `get-actor-run-log`, `abort-actor-run` |
| Datasets | `get-dataset` | `get-dataset-list` | `get-dataset-items`, `get-dataset-schema` |
| Key-value stores | `get-key-value-store` | `get-key-value-store-list` | `get-key-value-store-keys`, `get-key-value-store-record` |

**What the families share.** Every family has a plain `get-` tool named after the object itself, and every family has a second tool that adds `-list` to that name.

**Where they differ.** The remaining two names in each family are particular to it. The dataset family ends in `-items` and `-schema`. The key-value store family ends in `-keys` and `-record`. The run family has one `-log` tool and one tool with a different verb.

That different verb makes `abort-actor-run` the exception among the twelve names. The other eleven all begin with `get-`, including all four dataset tools and all four key-value store tools. Only the Actor run family combines three `get-` tools with an `abort-` tool.